Rakuten is a global technology company with over 70 businesses spanning e-commerce, travel, fintech, digital content and communications. Its company-wide AI strategy is called "AI-nization." Under that strategy, Rakuten first used Claude Code to accelerate software development. It then moved to building AI agents on Claude Managed Agents, Anthropic's suite of APIs for cloud-hosted agents, and those agents work alongside employees in every business function.